A vineyard's cellar-management app is getting an agent that adjusts tank schedules and orders barrels. The winemaker wants to sign off on every action, so the developer has added "check with me first" to the prompt.

Claude Managed Agents, in beta on Amazon Bedrock, has a setting made for this. The `always_ask` permission policy makes each tool call wait for approval. It belongs in two places. The first is the toolset's default:

```json
{"default_config": {"permission_policy": {"type": "always_ask"}}}
```

Java and PHP spell that path `defaultConfig.permissionPolicy`, while C# and Go use `DefaultConfig.PermissionPolicy`. The second place is every per-tool entry in `configs` (`Configs` in C# and Go) that names a different policy, because an entry's policy overrides its toolset's. Each such entry also gets `{"type": "always_ask"}`. Since this agent doesn't exist yet, the developer sets both in the request that creates it.